**When an Artifact version cannot be found**

Publishing new versions of an Artifact causes older ones to be dropped, so a `version_id` saved earlier may stop working in the Claude Compliance API, and listing the versions again is the fix. A nonexistent Artifact, or one the API key cannot read, fails the same way. So does a request made while the organization's customer-managed encryption key is unusable, and that request is worth repeating after the key is usable again. In all of these cases `GET /v1/compliance/apps/code/artifacts/{artifact_id}/versions/{version_id}` answers with `404`.